`ExtraHeaders` in C# v13, `option.WithHeader` in Go v2 and `putHeader` in Java v3 let an Anthropic SDK client send a gateway token and an API key together on Claude API version `2026-10-21`. In C#, set `X-Api-Key` with `ExtraHeaders` and keep `AuthToken`. In Go, set it with `option.WithHeader` and keep `option.WithAuthToken`. In Java, set both headers yourself. The gateway must remove its `Authorization` header before forwarding, because the Claude API expects one credential per request.

```java
AnthropicClient client = AnthropicOkHttpClient.builder()
    .putHeader("Authorization", "Bearer " + gatewayToken)
    .putHeader("X-Api-Key", apiKey)
    .build();
```